A support engineer noticed odd behavior in her MCP connections on Tuesday. On Wednesday she restarted everything and went looking for the earlier error output, but she found only that morning's messages.

The MCP Inspector v2 `mcpdo` command keeps connections in a background daemon named `mcpdod`. The daemon's stderr is captured in `mcpdod.log`, a file with mode `0600` in the daemon directory (default `~/.mcp-inspector`). That file is recreated each time the daemon starts, so it covers only the most recent run.

Restarts are easy to trigger: the daemon exits by itself about 60 seconds after its last connection closes, and the next command that needs it starts a fresh one. To keep a run's output, she copies the log before that happens:

```
cp ~/.mcp-inspector/mcpdod.log ~/mcpdod-tuesday.log
```